A boutique owner with eight social posts in her approved plan wants to know how much Canva work she is about to set off. The canva-creator skill in Anthropic's small-business plugin estimates a generation budget and shows it before Stage 1, the posting calendar. The default is 3 candidate designs per Canva-bound row, and each design costs about 5 API calls for autofill, export and polling. The skill gives Canva's limit as 100 requests per minute. Its example for eight rows reads:

```
Generation budget for this campaign:
  Canva (social) rows: 8
  Candidates per row:  3   (default — say "single candidate" to use 1)
  Total designs:       24
  API calls (approx):  ~120  (autofill + export + polling)

Canva limit: 100 requests/minute. This will take ~2-3 minutes of
generation, well within your tier limits. Proceed?
```